Day AI, an AI-Native CRM (customer relationship management system) with a listing in the Claude marketplace, provides Claude with email and notification tools through its Connector. The tool list names three: `create_email_draft`, `send_email` and `send_notification`. Drafting and sending email appear as two separate tools, and notifications have a tool of their own. The Connector's stated role is to give Claude direct access to a user's richly-structured customer data.